**Revising a presentation with Claude over several rounds**

Given a description of the content and the design you prefer, Claude produces a complete presentation, such as a client sales proposal, with slide layouts, data visualizations and uniform typography. That first output is a draft. The finished deliverable comes after a few rounds of revision, and it makes sense to plan for them from the start.

Revision is practical because the conversation retains what has already been decided. After several exchanges, an instruction like "go back to the color we used before" is enough, with no need to restate the background or begin again. Rounds of feedback go faster as a result, and the deck stays consistent from one version to the next.

One kind of follow-up changes the layout of a single slide. Pricing is where a client's executives slow down, so that slide deserves its own pass. A user who finds it too dense can ask Claude to break out the implementation fee and the annual subscription as separate line items, shift the support details into a smaller note at the bottom, and match the layout used in the rest of the deck.

Another kind reframes the story around the client's goals. Here the user asks Claude to rewrite the executive summary so that it opens with the challenges recorded in the discovery call notes and then explains how the proposal addresses each one. The request can also tell Claude to adopt the terms the client used in its RFP (request for proposal) and to stay within a fixed number of bullet points, for example four.